Checking whether a given API call qualifies for HIPAA or for zero data retention (ZDR) can start with its path. A call to `/v1/agents`, `/v1/environments` or `/v1/sessions` comes under the data handling status of Claude Managed Agents, a beta feature. For those paths HIPAA is marked "Not eligible". ZDR has the same mark, with self-hosted Managed Agents under Legacy ZDR as its exception.